# Reading shared artifacts in Claude Code: when approval is requested

Artifacts are live web pages that Claude Code publishes to claude.ai on Pro, Max, Ultra, Team, and Enterprise plans. When someone shares one with you, Claude can read it. You supply the URL or attach the artifact from the `/artifacts` list, and Claude Code can save the page's full source to a local file that Claude can open.

Beyond any prompt that your permission mode or rules call for, Claude Code can ask for approval in four situations before the Artifact tool performs the read.

The first is a cloud session without network access, which for a cloud environment means the **None** level. In auto mode, where a classifier reviews actions, the classifier can approve in your place. In a Cowork session, only you can approve.

The second is a public artifact from another organization. The tool asks you first, even in auto mode. Where Claude Code can't ask, as in `bypassPermissions` mode, the tool can't read one that you haven't approved in this conversation. These artifacts are readable by the tool only while feature-flag fetching is on.

The third arises from uncertainty. If Claude Code can't confirm who made the artifact, or can't confirm a cloud session's network setting, it asks, and your approval covers that one request. In auto mode, the classifier can approve or block the read instead of asking you.

The fourth is plan mode, in which Claude Code asks before the tool reads an artifact made by someone else in your organization.

When Claude reads an artifact with WebFetch, that tool's own prompting rules still apply.